A production scheduler sees that a lathe logged more running hours yesterday than the plant had planned for it, and he suspects a broken export. What most often explains this?

The OEE reference of Claude for Manufacturing's `daily-production-report` skill gives the usual cause: unscheduled overtime, meaning that the machine ran hours it was never scheduled for. One of its sanity checks is that run time is not greater than planned production time, and when the check fails the skill tells Claude to report it.

Planned production time is a definition configured per site by the plugin's `onboarding` skill: scheduled shift hours minus whatever the plant excludes, such as planned maintenance windows, breaks and scheduled changeovers. Availability, one of OEE's three components, is run time divided by planned production time, so the extra hours put it above 100%. The skill has Claude report that value without clamping it.